**The token is in a vault. Isn't that all the MCP setup there is?**

*I followed the hosted MCP connector and vault guides, so my MCP server's credentials are stored. We run our own Claude Managed Agents server. I figured I was finished.*

A self-hosted Claude Managed Agents server needs one more thing: the MCP server's host has to be on the server's allowlist for MCP servers. Storing the token in a vault doesn't replace that entry. The type of credential matters too. If you use OAuth credentials, add the host of the token endpoint as well as the MCP server's host. So before you connect, collect the MCP server's host and, for OAuth, the token endpoint's host, and get them added.